A QA engineer builds an agent that tests web checkouts. Besides many custom tools, it can drive a browser, which it needs only sometimes. He copies the on-demand flag from his custom tools onto the top level of the browser entry, and the Claude API rejects the request.

The placement is the cause. With the tool search tool (Claude 4.5 and later models), `defer_loading` keeps a tool out of context until Claude finds it. An ordinary tool carries the flag directly in its definition. The browser use toolset, `browser_toolset_20260801`, and the computer use toolset, `computer_toolset_20260801`, differ: each is a single entry grouping several member tools, and `defer_loading` is set per member inside that entry's `configs` object.

Setting the flag on the entry itself gets the request rejected. The fix is to remove it from the top level and set it for the member tools under `configs`.